`index.upsert` adds vectors to a Pinecone index. The Claude Cookbook tutorial "Claude RAG agents with LangChain v1" (March 14, 2024, Python, pinecone-client 3.1.0) calls it once per batch of 100 arXiv paper chunks, after converting the dataset to pandas and embedding the texts with `embed`, a LangChain `VoyageEmbeddings` object.

```python
data = dataset.to_pandas()
batch_size = 100
for i in range(0, len(data), batch_size):
    i_end = min(len(data), i + batch_size)
    batch = data.iloc[i:i_end]
    ids = [f"{x['doi']}-{x['chunk-id']}" for i, x in batch.iterrows()]
    texts = [x["chunk"] for _, x in batch.iterrows()]
    embeds = embed.embed_documents(texts)
    metadata = [
        {"text": x["chunk"], "source": x["source"], "title": x["title"]}
        for i, x in batch.iterrows()
    ]
    index.upsert(vectors=zip(ids, embeds, metadata, strict=False))
```